The founder of a small game studio keeps everything under her personal GitHub account: a private repository listing the team's Claude plugins, and a second private repository holding one of those plugins. She wonders whether claude.ai can pull from both.

On a Team or Enterprise plan, organization sync accepts a private github.com plugin source when it has the same owner as the marketplace repository, the one containing `.claude-plugin/marketplace.json`. Her two repositories share an owner, but personal accounts carry an extra condition. If the owner is a personal GitHub account and the marketplace is added on or after December 10, 2026, the private source must also be in the marketplace repository itself.

Adding the marketplace before that date, she can keep the plugin separate. From that date on, she places its folder in the marketplace repository and references it with a relative path starting with `./`.